**Q: Why does Claude Code ignore the cached `HTTPS_PROXY` from our server-managed `env` block at startup, when other cached settings apply right away?**

It's deliberate hardening. Claude Code withholds several categories of variables in the cached server-managed `env` block until the server confirms the payload for the session. Otherwise, a cached proxy, certificate authority, endpoint or credential value could redirect, intercept or re-authenticate the very fetch that confirms the settings.

Only the server-fetched cache is affected. Endpoint-managed settings deployed through MDM or `managed-settings.json` aren't withheld. If the fetch needs a proxy, set `HTTPS_PROXY` in an endpoint-managed `env` block (v2.1.223 or later), the shell environment or user settings.